The write report in the portfolio-rebalance-review skill of Anthropic's Claude for Financial Advisors plugin comes just before the closing directions and export question. Claude names, unprompted, whatever the run created in a connected system: one saved portfolio, and a second only where the advisor asked for the current-against-proposed comparison. Each gets one line in the advisor's language rather than the tool's, with its name so the advisor can find it later, since the plugin has no tool that deletes it. Only writes that happened are covered. It is a report, never softened into asking whether that was alright.